**PCM WAV up to 1 MiB for mod audio**

A PCM WAV file of at most 1 MiB is the format to convert to when the Desktop app can't play a Claude Code mod's clip in a cloud session in the Code tab. You'll know this is the problem from an error message containing `the app that shows this session can't play the clip`. To see that message, or whichever other cause is named, catch the rejection from `$.audio.play` and hand `error.message` to `$.ui.log`.